**Q: What ready-made themes ship with Anthropic's theme-factory skill? Names only is fine.**

There are 10 pre-set themes in theme-factory, the styling skill for Claude in the anthropics/skills GitHub repository. In the order that the skill lists them, they are:

1. Ocean Depths
2. Sunset Boulevard
3. Forest Canopy
4. Modern Minimalist
5. Golden Hour
6. Arctic Frost
7. Desert Rose
8. Tech Innovation
9. Botanical Garden
10. Midnight Galaxy

Each one combines a color palette with font pairings for headers and body text, and each appears in the skill's `theme-showcase.pdf` file, where users can see the themes visually.